# The Advisor Tool in Claude Code

Claude Code's advisor tool divides a session between two models. The main model does the work turn by turn, and a second, typically stronger model called the advisor is consulted at key moments. Typical moments come just before Claude commits to an approach, when an error keeps returning, and just before Claude declares a task complete. The user selects the model that serves as advisor, while the timing of each consultation is Claude's decision.

During a consultation, the advisor is given the full conversation, including every tool call and its result. It replies with guidance, which Claude applies before it continues.

The advisor is a server tool, meaning that it runs on Anthropic's infrastructure. Both subscription accounts and API-billed accounts can use it. It requires the Anthropic API, Claude Platform on AWS, or Claude Models on Google Cloud (Anthropic managed), with Claude Code v2.1.300 or later on the last two.

The arrangement suits long, multi-step tasks in which most turns are routine but the quality of the plan determines the outcome. A large refactor has this shape. So does a debugging session with a recurring error, or a task that needs an independent check before Claude calls it done. Short tasks with little to plan gain less, as does work in which every turn needs the strongest model. Switching the main model is the better choice for those.

The feature is deprecated and turns off in January 2027, and its behavior, pricing, and availability may change.